**iOS and Android compared in the Zoom Meeting SDK for React Native**

The Zoom Meeting SDK for React Native is described in the architecture notes of the partner-built Zoom plugin for Claude, in the anthropics/knowledge-work-plugins repository. Those notes list four layers. Two of them are listed with no platform distinction: the JS API layer, which is `@zoom/meetingsdk-react-native`, and the context/hook layer, made up of `ZoomSDKProvider` and `useZoom`. The other two, the native module layer and the Zoom native SDK layer, differ between iOS and Android, and so do some options and the reading of error codes.

| Aspect | iOS | Android |
|---|---|---|
| Native module layer | `RNZoomSDK`, in Objective-C | `RNZoomSDK`, in Java |
| Zoom native SDK layer | MobileRTC | ZoomSDK |
| Example of a platform-specific option | `bundleResPath` | `logSize` |
| Reference for numeric error codes from native | iOS documentation | Android documentation |

The native module keeps the name `RNZoomSDK` on both platforms, so only its implementation language tells the two versions apart. The Zoom native SDKs, by contrast, have different names: MobileRTC is the iOS one and ZoomSDK is the Android one.

Options do not all apply to both platforms. The notes give two examples, with `logSize` belonging to Android and `bundleResPath` belonging to iOS. For errors, the notes state that a numeric code coming from native must be interpreted with the platform's documentation, which means the iOS docs for an iOS app and the Android docs for an Android app.